**When the Windows network fence is re-verified**

A re-install that changes the sandbox account, or a session requesting the other loopback mode with `network.allowLocalBinding`, ends the reuse of an earlier passed network check; otherwise a successful result holds until the process ends. The check sends a probe under the write-restricted token and expects the egress fence, the filters blocking the sandbox account's direct connections, to stop it. An unblocked probe means startup fails. This verification is performed by `initialize()` in Anthropic Sandbox Runtime (srt) on Windows, where support is in alpha.